Bun's HTTP server, when given a handed-in connection, goes on reading a request that has been paused, and it signals room to write even as its socket's queue gets longer. That behaviour would undermine backpressure, in which a slow client slows the upstream's response and a slow upstream slows the client's upload so that the proxy buffers neither. On Bun, the socket is instead paused and its queue monitored directly by `srt-proxy`, the proxy-only mode of Anthropic's Sandbox Runtime.